A product manager at a furniture company spends Monday mornings opening Outlook, scrolling through launch emails and copying bits into a chat window so an assistant can summarize them. Claude's Microsoft 365 connector removes the copying. Once a Microsoft account is connected, she simply asks a question that needs her data, such as "Summarize email conversations about the product launch," and Claude detects which tools it needs and retrieves the relevant content. Actions work the same way: "Schedule a 30-minute sync with the design team next Tuesday" uses write tools, the tools that change data, which a work or school account has only if an admin enabled them. The connector is available on Free, Pro, Max, Ultra, Team, and Enterprise plans. Prompts that name SharePoint or Teams need a work or school account; a personal Microsoft account doesn't include those services.